**Troubleshooting Briefing: Failure Domains in Zoom Meeting SDK iOS Apps**

The partner-built Zoom plugin for Claude, published in the anthropics/knowledge-work-plugins GitHub repository, includes an iOS lifecycle workflow guide for the Zoom Meeting SDK. The guide names four failure domains, meaning four areas in which an integration can go wrong:

- **Signature data** that has expired or does not match.
- **A role/host-token mismatch** in the start flow.
- **App lifecycle interruption**, for which the guide gives three examples: a phone call, an audio route change and the app going to the background.
- **Incomplete delegate registration** before meeting transitions.

These domains sit beside the guide's six-step core sequence, which gives the order of work in the app. Launch and permission strategy come first, and SDK initialization with its auth callbacks comes second. The third step is the decision branch between joining and starting a meeting. In-meeting event wiring is fourth, background/foreground transitions and interruption recovery are fifth, and leave/end with cleanup is sixth.

Lifecycle interruption has a direct counterpart in that sequence. The guide treats phone calls, audio route changes and backgrounding as possible causes of failure, and it gives the fifth step to background/foreground transitions and recovery from interruptions. A developer whose app misbehaves after an incoming phone call is therefore looking at the third failure domain and at step five.

Two other domains come with a stated scope. The role/host-token mismatch is tied to the start flow, and the delegate registration problem is defined by timing: registration that is still incomplete before meeting transitions take place.